**Q: I've been building against Anthropic's SDK for a while. I assumed the claude-api skill in the Document Skills plugin was just a list of model names and prices. Is there more to it?**

There is quite a bit more. In the Document Skills plugin from the Claude marketplace, claude-api is described as a reference for the Claude API and the Anthropic SDK. Model IDs and pricing are the first two topics, but it also covers parameters, streaming, tool use, MCP, agents, caching, token counting and model migration. The skill's description includes a trigger, meaning an instruction about when Claude should read it: "TRIGGER — read BEFORE opening the target file." Claude is told to consult the reference first and open the target file afterward.